On Opus 4.6 and Sonnet 4.6, `ThinkingConfigParamOfEnabled(budgetTokens)` has deprecated status. This Anthropic Go SDK helper sets a token budget for thinking, the internal reasoning Claude does on a Claude API request. It is not removed on these two models, unlike Opus 4.7+ and Sonnet 5+, where it returns a 400. Both 4.6 models should be called with adaptive thinking, in which Claude determines how much to reason:

```go
adaptive := anthropic.ThinkingConfigAdaptiveParam{}
thinking := anthropic.ThinkingConfigParamUnion{OfAdaptive: &adaptive}
```